`issuer_url`, in a Claude Workload Identity Federation (WIF) issuer for AWS STS, holds the AWS account's own STS address in the form `https://<uuid>.tokens.sts.global.api.aws`. That address is unique to the account. It exposes a public JWKS (JSON Web Key Set) endpoint, which is why `jwks` is set to discovery mode.

```json
{
  "name": "aws-sts",
  "issuer_url": "https://<uuid>.tokens.sts.global.api.aws",
  "jwks": { "type": "discovery" }
}
```